**Q: We script all our provisioning. Creating an EFS workspace over the Admin API returned `baa_confirmation_required`. What now, and are there other cases where the API isn't the way?**

Create that workspace in the Claude Console. For an Enterprise Frontier Safeguards (EFS) workspace on Claude Platform, two situations call for the Console in place of the Admin API. One is yours: the create request comes back with `baa_confirmation_required`. The other is needing approval of a user profile for your whole application, because the Console can request that approval. In either case, go to the Workspaces page and follow **Create workspace**. Outside those two situations, you can create the workspace with the Admin API.